A client assertion is the JWT from your identity provider that authenticates your app to auth.claude.com when it refreshes a Linked billing customer's OAuth tokens (Claude Platform OAuth, beta). Read it from its file again for every refresh instead of reusing an earlier read. The refresh request also leaves out any `scope` parameter. This Python function does the read each time it is called:

```python
import os
from pathlib import Path


def client_assertion() -> str:
    return Path(os.environ["CLIENT_ASSERTION_FILE"]).read_text().strip()
```